A remote session that used to appear in Compliance API results and no longer does may have been deleted, and a deleted session's transcript is unrecoverable through that API. The deletion would have come from somewhere else, for instance a deleted chat or project. It cannot have come from the session endpoints, which Claude Enterprise organizations can use solely for reading, whether the session is local or remote.